**`deployments.get` also reads deployment runs**

On Claude Models on Google Cloud (Anthropic managed), the IAM permission `deployments.get` authorizes three routes, covering one deployment as well as deployment runs:

```
GET /v1/deployments/{deployment_id}
GET /v1/deployment_runs
GET /v1/deployment_runs/{deployment_run_id}
```

It is part of `roles/claude.admin`, `roles/claude.user` and `roles/claude.viewer`. Its sibling `deployments.list` is narrower and authorizes just `GET /v1/deployments`, so it plays no part in listing runs.